**Logs show a request used `file_011CNha8iCJcU1wXNR6q4V8w`. Which file was that? Python, Claude API.**

Ask the Files API for its metadata. `client.files.retrieve_metadata` takes the ID string and returns an object whose `filename` attribute gives the name and whose `mime_type` attribute gives the content type:

```python
import anthropic

client = anthropic.Anthropic()

file_info = client.files.retrieve_metadata("file_011CNha8iCJcU1wXNR6q4V8w")
print(f"Filename: {file_info.filename}")
print(f"MIME type: {file_info.mime_type}")
```

There's no need to loop through `client.files.list()` hunting for a match when you already hold the ID. This lookup describes the file without giving you its contents; downloading is a separate method, restricted to files that the code execution tool or skills created. Use SDK 0.124.0 or later, with no beta header.